**`Content-Type`, `anthropic-version` and `anthropic-beta` on cloud platforms**

`Content-Type`, `anthropic-version` and `anthropic-beta` are three headers that the Create Session examples for Claude Managed Agents send on both Claude Platform on AWS and Google Cloud (Anthropic managed). They declare a JSON body, the API version `2026-10-21`, and the beta identifier `managed-agents-2026-04-01`. Authentication is added separately and differs by platform.

```bash
-H 'Content-Type: application/json' \
-H 'anthropic-version: 2026-10-21' \
-H 'anthropic-beta: managed-agents-2026-04-01'
```